The team behind a code-review bot already ships its server logs to a search tool with alerts. One developer has been tracking credential dates in a spreadsheet that nobody updates, and she would prefer that the system signal when time is short.

Self-hosted Claude Managed Agents on Kubernetes provides such a signal for environment keys, the 365-day credentials that polling processes use with the server. During a key's last 30 days, the server logs a warning on each request that uses the key. The warning starts with this text:

```text
environment key is within 30 days of expiry
```

She can match that prefix in the server's logs and alert on it. The warning is tied to requests that use the key, so it repeats throughout the final 30 days while the key is in use.